Blogs, sites and workflows sit alongside funnels, contacts, courses, emails, store and forms among the parts of ClickFunnels that Claude can work with once it is connected to an account. That breadth is claimed in the Claude marketplace listing for the ClickFunnels connector, which says that the connector reaches every major area of ClickFunnels and gives these nine as areas it includes.